Locating where an application rewrites earlier turns is one question, and sizing the loss once the Claude API enforces preserved thinking is another. Preserved thinking requires each replayed `thinking` block to match the conversation behind it. The first question can be answered on live traffic, because a request with only a beta header leaves the model's input as it was. The second belongs on a test slice, where each request also sets `thinking.block_binding.prefix_mismatch_behavior` to `"drop_block"`. Both approaches use the same header, `anthropic-beta: thinking-binding-controls-2026-08-01`.